The usage dashboard in Claude's Settings > Usage shows consumption in real time. For Pro, Max, and Ultra subscribers, it clearly distinguishes usage that falls under the plan's included limits from consumption of usage credits, the pay-as-you-go balance used beyond those limits. Subscribers can also monitor current spending, meaning month-to-date usage credit costs, and review usage history to see past consumption patterns and optimize future use.